When an operator of a Claude Code self-hosted environment signs in with a claude.ai account, the browser pulls checks from `challenges.cloudflare.com`, `captcha.claudeusercontent.com`, `hcaptcha.com` and `*.hcaptcha.com`, along with scripts from `assets-proxy.anthropic.com`. The sign-in itself passes through three hosts: `platform.claude.com`, `claude.com` and `claude.ai`. It belongs on a host with suitable egress, and session containers should not be opened up for it. In this Team and Enterprise public beta, the command that starts the flow is interactive `claude auth login`.